Watching a migration begin, Ignatius sees a single agent get going while its identical siblings sit idle for a few seconds and then start all together. He suspects something is stuck.

This is intended behavior in Claude Code dynamic workflows, the scripts that orchestrate many subagents. When a fan-out launches several matching agents at once (agents that share the same prompt-cache prefix), Claude Code lets the first one go and holds the others until its response begins. The held agents are then released together, and their first requests read the shared cached prefix. Without the hold, each would process that prefix uncached.

The wait has a ceiling, set in milliseconds by `CLAUDE_CODE_WORKFLOW_PREFIX_STAGGER_MS`. Its default is `5000`, so siblings start at most 5 seconds after the first agent. Ignatius can set it to `0` to turn the hold off.